Browsing a company bucket, a developer for a legal-drafting product finds a folder whose name looks like `8a3f2c1e-5b7d-4e9a-a1c6-2f4e8d0b7c35`. He wants to rename it to something readable and drop some team notes inside.

The folder carries the Anthropic organization ID, and the bucket is the Google Cloud Storage bucket for customer-owned storage. That feature of Enterprise Frontier Safeguards (beta) on Claude Platform keeps a workspace's Sealed Safety Data in your own cloud account. Objects in this folder must not be changed, moved, or deleted, and you must not add new ones. His rename would move objects, and his notes would add them.

One exception exists. The team's response files are placed inside that folder, under `review-responses/`. General notes aren't covered by the exception, so he should store them somewhere else.